What does Claude start with in a Slack channel that nobody has configured anywhere? A coffee roaster's developer needs the answer for a test fixture, where the channel, its workspace and the organization's Slack defaults are all empty.

The Claude Tag API (beta, Claude Enterprise organizations only) has a fallback for each of its six settings when no level sets it:

```json
{
  "enabled": true,
  "instructions": null,
  "model": null,
  "environment_id": null,
  "guest_policy": {"type": "restrict"},
  "reply_mode": null
}
```

Only two fallbacks are concrete values. `enabled` is `true`, so Claude is on, and `guest_policy`, which controls what Claude does while a Slack guest is in the channel, is `{"type": "restrict"}`. The other four are `null`. A `null` model doesn't mean that there is no model: the product's default model applies. The fixture should expect Claude switched on, not off.